# Revoking a certificate authority on a Claude Enterprise MCP tunnel

Each Claude Enterprise MCP tunnel has a page under **Organization settings > Tunnels** in claude.ai, and its **Certificates** area shows the tunnel's certificate authorities (CAs). An Owner (Owner or Primary Owner) revokes CAs there, and only when a step or fix calls for it. For a research preview tunnel, the procedure holds only on release 3.0.0 or later.

Revocation has no grace period. The moment a CA is revoked, requests fail on every install that still uses it, and the failures last until an Owner adds that CA again or the CA is replaced. The procedure is therefore built to prove that a CA is unused before anyone touches it.

The first stage is an inventory. You print the CA fingerprint of each install of the tunnel, counting stopped installs and those that share a cluster or host. On Helm, each print uses that install's own name and cluster context; on Docker Compose, it runs from that install's own deployment directory. An added host uses the CA of its first host.

The second stage extends the inventory with any old CA that a proxy might still serve.

In the third stage, an Owner compares the list with the entries under **Certificates** that aren't revoked, and revokes only a CA that is absent from the list. Two preconditions apply: no CA replacement is under way, and each install passes a tool call test on the CA that stays. An install needs no test if it serves no requests or if its CA is revoked or expired, yet its CA remains on the list. A replacement that halted at the limit of two CAs isn't treated as under way.